# Code review: a cleanup step that archives a Claude API federation rule

A teammate adds this shell step to retire a federation rule, the Claude API object that mints OAuth access tokens for an external OIDC identity:

```bash
curl https://api.anthropic.com/v1/organizations/federation_rules/$FEDERATION_RULE_ID/archive \
    -X POST \
    -H 'Content-Length: 0' \
    -H 'anthropic-version: 2026-10-21' \
    -H "Authorization: Bearer $ANTHROPIC_API_KEY"
```

**Route: correct.** Archiving is a `POST` to `/v1/organizations/federation_rules/{federation_rule_id}/archive`. `$FEDERATION_RULE_ID` fills the string path parameter `federation_rule_id`, which identifies the rule being archived.

**Body and headers: correct.** The request carries no body, and `Content-Length: 0` says so. Sending `anthropic-version: 2026-10-21` is fine, although that header is optional on this endpoint.

**Credential: please add a comment.** A reader may see `$ANTHROPIC_API_KEY` and supply an Admin API key, which this endpoint refuses. The bearer value has to be an OAuth access token with the `org:admin` scope.

**Retries: no guard needed.** You asked whether a rerun of the job could do harm. The archive operation is idempotent. Calling it on a rule that is already archived returns that rule, and `archived_at` keeps the timestamp of the first archive.

**Error handling: missing.** The step ignores failures. Besides the general HTTP errors, this endpoint can answer with status 403 and the error code `sandbox_egress_restricted`. The code is found at `error.details.error_code` in the response body, so log that value when the call fails.